**Finding when a Claude Tag domain entry last changed**

To learn when an allow or block entry in a Claude Tag Bundle was last modified, read `updated_at`; the time it was added is in `created_at`. Both are RFC 3339 timestamps. The same response from the beta, Enterprise-only Claude Tag API shows the owning Bundle in `bundle_id`, marks a read-only entry with `read_only` set to `true`, and carries any extra condition in `match.condition`. It also repeats `match` and `action`, gives an `id` prefixed with `apr_`, and has the fixed `type` value `bundle_domain`.